**Do I list seven tools to exclude one?**

*In Python, I want a Claude Managed Agents agent that has the built-in tools minus URL fetching. Must I enumerate the others?*

You only name the tool being removed. Including `agent_toolset_20260401` enables the whole set by default, so one `configs` entry is enough:

```python
agent = client.beta.agents.create(
    name="Coding Assistant",
    model="claude-opus-5-6",
    tools=[
        {
            "type": "agent_toolset_20260401",
            "configs": [
                {"name": "web_fetch", "enabled": False},
            ],
        },
    ],
)
```

This creates a `claude-opus-5-6` agent that keeps `bash`, `read`, `write`, `edit`, `glob`, `grep` and `web_search`, with `web_fetch` disabled. The call sits under `client.beta` and Claude Managed Agents is in beta (header `managed-agents-2026-04-01`). On Amazon Bedrock, `web_search` is also unavailable, along with `web_fetch`.